**Q: How do I use a value the user entered for my Claude Code plugin? Does it work inside skill text too?**

Write `${user_config.KEY}`, where `KEY` is the option's key in the `userConfig` block of `plugin.json`. For an option named `api_endpoint`, that is `${user_config.api_endpoint}`. Claude Code substitutes the saved value in MCP server config, LSP server config, the `args` of exec-form hooks, and skill and agent content.

Skills and agents carry one restriction: only non-sensitive values are substituted there. A reference to an option marked `"sensitive": true` becomes a placeholder in skill or agent content, so a token won't appear in that text. Shell-form hook commands, monitor commands, and MCP `headersHelper` reject the `${user_config.*}` syntax altogether.